Two complaints reach the developer of a ferry operator's Claude support chatbot in the same week. Finance notices that the HTTP service calls the Claude API again and again for the same question about bringing bicycles aboard. A passenger writes that she opened the timetable page in the middle of a rebooking chat, came back, and had to explain her trip from the start.

Each complaint matches a characteristic that the chatbot's HTTP service could have. Caching addresses the first: implementing it can reduce unnecessary API calls and improve response times. Context retention addresses the second: maintaining context when a user navigates away and returns is important for continuity in a conversation.

Both are suggested for the API wrapper, the service built around the chatbot code with a framework such as Flask or FastAPI. The third suggested characteristic is Server-Sent Events (SSE), for real-time streaming to the client.